A fleet-maintenance log summarizer needs a one-word state for each trucking company, and a developer has begun writing loops to work out the worst limit Anthropic has placed on each. Claude Platform already supplies the summary. Each company's user profile (the record for that end customer) has `enforcement_status`, which condenses its open enforcement actions:

* `banned`: a ban is open.
* `restricted`: one or more actions are open, and none is a ban.
* `unrestricted`: the profile shows no open action.

A company with both a restriction and a ban open therefore reads `banned`.

Keep the error handling on inference calls even for `unrestricted` companies. Anthropic can still refuse a request carrying the profile's ID for a reason the enforcement fields don't show. Anthropic can also add values, so give unknown ones a fallback, and note that on Claude Platform on AWS the fields don't always report actions.